How can a dynamic workflow run have dozens of threads working at once when a session's ordinary subagent threads stop at 25? Claude Managed Agents (beta) exempts a workflow run's threads, along with advisor threads, from that count. Every other thread beneath the primary thread is included, even while idle, until it is archived. In the Python SDK, archiving one looks like this:

```python
client.beta.sessions.threads.archive(thread_id, session_id=session_id)
```

The cap in question is the maximum of 25 child threads per session.